Amara maintains a typed wrapper around the Anthropic HTTP calls her company makes. She is defining the payload for editing an organization's event receiver and needs to decide which properties exist and which to mark as required.

For the Claude API's Update Organization Webhook Endpoint request (`POST /v1/organizations/webhooks/{webhook_endpoint_id}`, in beta behind `anthropic-beta: webhooks-2026-10-07`), the body has five parameters, and none is required:

- `description`: notes about the endpoint
- `enabled_events`: the event types to deliver
- `name`: a short label
- `state`: `"disabled"` or `"enabled"`
- `url`: the HTTPS address for deliveries

All five should be optional in her type. Her wrapper should serialize only the properties a caller sets, because the API changes just the fields that are sent.